**`stop-hook-nudge.sh`**

`stop-hook-nudge.sh` is the reference `Stop` hook script for Claude Code self-hosted runners (public beta, Team and Enterprise plans). When Claude finishes responding, it nudges Claude once per turn if the project has uncommitted changes or unpushed commits. Save it as `~/.claude/hooks/stop-hook-nudge.sh` on the runner host, make it executable, and merge this block into the host's `~/.claude/settings.json`, which the runner seeds into every session:

```json
{
  "hooks": {
    "Stop": [
      {
        "hooks": [
          {
            "type": "command",
            "timeout": 10,
            "command": "\"$CLAUDE_CONFIG_DIR/hooks/stop-hook-nudge.sh\""
          }
        ]
      }
    ]
  }
}
```